**Q: I run maintenance at a plant and I'm curious what Claude does day to day for TAMKO's plant leaders. Any concrete examples?**

CEO David Humphreys described two in his interview with Anthropic, both part of TAMKO Building Products' reliability work. The first is a daily routine. Claude reads TAMKO's process data along with the notes that operators and technicians type up during each shift, sorts out which alarms actually matter, and gives each plant leader the top three issues every morning, so the leaders don't have to dig.

The second was an analysis TAMKO had wanted for years. Humphreys said Claude worked out how long each equipment component typically lasts before it fails, and did so in about 24 hours. Outside help, he said, would have taken months.